Retry logic for the Messages API on Claude Platform can treat one encryption-related failure as retryable: the case where the key management service holding a workspace's customer-managed key (CMEK) is out of reach. Requests can still succeed for as long as an hour into such an outage. Once they start failing, the Messages API responds with a 503 error, and the code to look for on it is `cmek_key_unreachable`.